**Decision guide: labels alone, or labels plus file content?**

An AI security server for Inference hooks (Claude Enterprise) gives allow or deny verdicts on uploads through file frames when file checks, a beta feature, are on. The organization chooses whether frames include the file by setting **Send file content**.

**Labels alone are possible.** The `sensitivity_labels` object, which reports Microsoft Purview labels, is independent of whether `content` holds the file. A label rule works with content off, and such frames are small.

**Labels alone have a limit.** They report what the file says about itself. Because a label is only text in the file, a person who can edit the file can change or strip it.

**Content lets you inspect the bytes.** `content.type` is then `base64`, and `data` is the entire file as the upload route received it, encoded per RFC 4648 section 4 with padding.

**Content has a size cost.** The frame runs about a third larger than the file, so a 30 MiB file, the default limit, yields about 40 MiB. Before the setting goes on, either the server accepts uncompressed bodies up to the 64 MiB frame ceiling, or an Owner lowers **Largest file size (MB)** to keep file frames within the server's limit. Lowering it leaves prompt frames as large as before.

**Either way, plan for `not_sent`.** Its `reason` is `not_enabled` when the organization has content off, `not_supported` when the upload route doesn't send content, and `null` when neither applies. Your own policy then decides from the rest of the frame.